A local newspaper's research desk tool drafts with a Sonnet model and fact-checks with an Opus model. Some jobs are still pinned to older versions. Before hooking Claude up to a hosted archive-search tool server, the developer needs to know which pinned models can come along.

The feature in question is the MCP connector, in beta, which reaches remote Model Context Protocol (MCP) servers from the Messages API. It supports seven Opus models and four Sonnet models.

- Opus: `claude-opus-5-6`, `claude-opus-5-5`, `claude-opus-5`, `claude-opus-4-8`, `claude-opus-4-7`, `claude-opus-4-6`, `claude-opus-4-5-20251101`
- Sonnet: `claude-sonnet-5-6`, `claude-sonnet-5-5`, `claude-sonnet-5`, `claude-sonnet-4-6`

The developer compares each job's `model` value with these IDs. A fact-check job on `claude-opus-4-6` and a drafting job on `claude-sonnet-4-6` both qualify. A job pinned to an Opus or Sonnet ID that is absent from the lists should move to a listed one before it gets `mcp_servers`.